Running one eval across many models and settings needs those values to be passed in from outside. The entrypoint that runs the eval should accept `model` as a top-level argument, and ideally the output-token cap, reasoning/thinking settings and temperature too. A model ID written into the call site forces a refactor before any such sweep can begin. For this reason the eval-audit-and-sweep skill in Anthropic's "Picking the Right Model" workshop checks for it in the Phase 1 audit, ahead of the Phase 2 sweep, under the heading "Model and knobs are exposed, not hard-coded".